**Which field answers the question? Reading a Claude Tag Slack channel object**

The beta Claude API endpoint Set Up Slack Channel (`POST /v1/organizations/claude_tag/slack_channels`) returns a `BetaClaudeTagSlackChannel`. This guide matches common questions to the field that answers them.

*Which settings level decided whether Claude is on, or which model it uses?* Read `sources.enabled` or `sources.model`. Like `sources.environment_id`, `sources.guest_policy` and `sources.reply_mode`, each holds a single `BetaClaudeTagSettingSource` that names the level, or null.

*Who wrote the instructions that Claude follows?* Read `sources.instructions`, and expect a list. Instructions add up across levels, so the array names every level that contributes text, ordered broadest first, which is the order in which the text is joined. An empty array means that no level contributes any.

*Does this channel store a reply mode?* The reply mode governs how Claude takes part in the channel: `automatic`, `mention_only`, `always_awake` or `thread`. Only a channel stores one. When it does, `sources.reply_mode` names the channel. With `include_inherited=true`, which returns the settings that apply in the channel, a channel with no stored mode has `default` as its source.

*Did a setting change since the last read?* `updated_at` cannot confirm that alone. This date-time advances whenever a setting changes, yet it may also advance because of a change that appears in no response. Treat a later value as a prompt to read the channel again and compare.

*Was a Bundle attached or detached?* `updated_at` is the wrong signal for this, since neither action moves it by itself.